Invite only is the default provisioning mode for Claude and Claude Console organizations. Under it, everything about membership is handled by hand in Claude or Console settings: users are added manually, removed manually, and their roles and seat types are changed manually. A new member can join only after an existing member invites them. Having single sign-on (SSO) access does not by itself add a person to the organization.